**Letter to a new teammate: four ways our server can break connector sign-up**

Welcome. You now own the authorization server behind our listed Claude connector. It supports sign-up from the connector, part of the Signing in with Claude beta, so endpoints and behavior can still change. People who add the connector get a dialog box in Claude with two choices, **Continue with Claude** and **Use a different login**. Here is what tends to go wrong.

The session cookie comes first. With `SameSite=Strict`, Claude's request can be gone by the time the person comes back to us, so the cookie uses `SameSite=Lax`. A session reset at login causes the same loss. Whenever the server starts a fresh session at login, it has to move Claude's request into that new session.

Next is the Content Security Policy. A `form-action` directive can block the redirect and leave the browser sitting on our page after a form post. The directive must list `https://auth.claude.com` and the origin of Claude's `redirect_uri`.

The last problem is a report that both choices do the same thing. Work through three causes in this order:

1. The browser is logged in to our product, so the server might jump to our permission screen either way. Log out and repeat the attempt.
2. Our authorization URL carries an `idp_hint` value of its own. Claude then leaves out `idp_hint=claude`, and the remedy is to tell Anthropic support about our value.
3. Our server never reads the parameter. Open the code that handles `idp_hint` only after ruling out the first two.